The Zapier connector for Claude groups its one-off actions by job, and one of those jobs is leads and CRM (customer relationship management). In this category, Claude can add or update contacts and deals. The marketplace listing names six systems for it: HubSpot, Salesforce, Pipedrive, Follow Up Boss, HighLevel, and Zoho CRM.